How many opt-ins does it take to let a low-cost model check its plan with a stronger one? The question comes from an engineer whose agent rebalances bikes across a city's docking stations and who expects a separate switch for every option.

The feature is the advisor tool, in beta: an executor model consults an advisor model mid-generation. It has exactly one required beta header, and that header is listed for the Messages API alone:

```
advisor-tool-2026-03-01
```

With it, the request's `tools` carries an entry of type `advisor_20260301` naming the advisor model, and the entry accepts `max_uses`, `max_tokens` and caching options. The two strings share a date but differ in spelling: the header uses hyphens, and the tool type uses an underscore.

Claude Managed Agents is not listed for this header. There, the advisor is set through `advisor` in the agent's `multiagent` block.